**`MODEL` in the Agent SDK workshop's `config.py`**

`MODEL` is the setting in `config.py` that selects the model in Anthropic's Agent SDK workshop, which uses the Claude Agent SDK for Python. It accepts any model ID that your API key has access to.

```python
MODEL = "claude-sonnet-4-6"
```

The workshop lists three options. `claude-sonnet-4-6` is its default and is fast and cheap. `claude-opus-4-6` is slower and pricier but gives the highest quality of the three. `claude-haiku-4-5` is the fastest and is good for sub-agents, the workers a main agent delegates to.